A junior lawyer is taking on a new engagement tomorrow and wants to gather the right information from the partner beforehand. In the corporate-legal plugin of Anthropic's claude-for-legal repository, `/corporate-legal:matter-workspace new <slug>` runs an intake interview before creating the matter's workspace. It asks for the client, meaning the party represented, or the internal business unit if in-house. It asks for the counterparty, which may be several parties, then the matter type and the confidentiality level. Key facts come in 2–5 sentences covering what the matter is about, who the stakeholders are and what is at stake. The interview also collects matter-specific overrides to the practice playbook; one example given is "client requires 24-month LoL cap not 12". Finally it asks for related matters, identified by their slugs, the short names of connected workspaces.